# Which inference domains does your Claude for M365 connection path need?

When the Claude for M365 Office add-ins run on a third-party platform (3P), users sign in with Microsoft Entra ID and the IT admin picks one of four connection paths. Each path adds its own entries to the domains that every 3P deployment requires. Find your path below.

**If you chose the LLM gateway path,** allow your organization's gateway URL, which handles inference.

**If you chose Bedrock direct,** allow two Amazon domains:

- `sts.amazonaws.com`, where AWS STS trades the Entra ID token for temporary Bedrock credentials.
- `bedrock-runtime.<region>.amazonaws.com`, the inference endpoint, with your configured AWS region in place of `<region>`.

**If you chose Vertex AI direct,** allow four Google domains:

- `accounts.google.com` for the OAuth consent screen.
- `oauth2.googleapis.com` for token exchange and refresh.
- `aiplatform.googleapis.com`, the global inference endpoint.
- `<region>-aiplatform.googleapis.com`, the regional endpoint for your GCP region.

Then ask two follow-up questions. Is the region `us` or `eu`? If so, add the multi-region endpoints `aiplatform.us.rep.googleapis.com` and `aiplatform.eu.rep.googleapis.com`. Is a gateway or proxy of your own set in `gcp_base_url`? If so, allow its URL. Connections made while that setting is present skip the global and regional `aiplatform` hosts, although Google sign-in continues to use `accounts.google.com` and `oauth2.googleapis.com`.

**If you chose Foundry direct,** allow `<resource>.services.ai.azure.com`, substituting the name of your Microsoft Foundry resource. An organization that sets its own gateway or proxy in `azure_base_url` allows that URL instead, since connections made while it is set don't call the resource endpoint.